**Q: Could someone paste a working curl for enabling a Claude API federation rule on a workspace? And is the Bearer value just my API key?**

This calls the Claude API's beta Add Federation Rule Workspace endpoint:

```bash
curl https://api.anthropic.com/v1/organizations/federation_rules/$FEDERATION_RULE_ID/workspaces \
    -H 'Content-Type: application/json' \
    -H 'anthropic-version: 2026-10-21' \
    -H "Authorization: Bearer $ANTHROPIC_API_KEY" \
    -d '{
          "workspace_id": "wrkspc_01AbCdEfGhJkLmNpQrStUvWx"
        }'
```

Don't let the variable name mislead you. The value in `$ANTHROPIC_API_KEY` must be an OAuth access token with the `org:admin` scope, obtained from `ant auth login --scope org:admin` or from a workload identity federation rule. Admin API keys are not accepted. Set `$FEDERATION_RULE_ID` to your rule's ID and replace the sample `workspace_id` with your workspace's tagged ID.